A founder has been selling a bicycle lock in the US for 18 months and only now asks the company's lawyer about protecting it. His co-founder showed a second design at a trade fair last month and wants protection in Germany and China.

Their lawyer runs both through `/ip-legal:invention-intake`, from the ip-legal plugin in Anthropic's claude-for-legal repository. The skill marks an invention 🔴 likely barred in two cases. The first is public disclosure, sale or offer for sale in the US more than 12 months ago, because the 35 U.S.C. § 102(b) one-year grace period has run; the lock fits here. The second is any public disclosure, anywhere, before filing, because the EU, China, Japan and most countries outside the US apply an absolute novelty bar. That covers the trade-fair design: where the business cares about foreign rights, the disclosure is potentially fatal even if the US is still open.